An identity token fetched from Google's metadata server without its `email` claim is the most frequent Google Cloud reason a Claude API token exchange is denied. Adding `format=full` to the token request puts the claim in. To confirm why a Workload Identity Federation attempt was refused, open the authentication history at `platform.claude.com/keys/workload-identity?tab=history` in the Claude Console, because the caller may see only an opaque `401` whose message is `Authentication failed` and whose error is `authentication_error`.